`content_block_start` and `content_block_delta` are the two events that describe a search call when Claude's web search tool is streamed through the Messages API. The start event opens a `server_tool_use` block named `web_search`. The delta event has type `input_json_delta` and delivers the query as JSON text in `partial_json`.

```sse
event: content_block_start
data: {"type": "content_block_start", "index": 1, "content_block": {"type": "server_tool_use", "id": "srvtoolu_xyz789", "name": "web_search"}}

event: content_block_delta
data: {"type": "content_block_delta", "index": 1, "delta": {"type": "input_json_delta", "partial_json": "{\"query\":\"latest quantum computing breakthroughs 2025\"}"}}
```